**How to connect GitHub Actions through workload identity federation (Python)**

Workload identity federation (WIF) in Anthropic's Admin API is built from three objects: a service account, an issuer that describes the external identity provider, and a rule that maps matching tokens from that issuer to the service account. These endpoints reject API keys, so supply an `org:admin` OAuth token through `ANTHROPIC_AUTH_TOKEN`.

**1. Create the service account.**

```python
sa = client.beta.organization.service_accounts.create(name="inference-worker", organization_role="developer")
```

**2. Register GitHub Actions as the issuer.**

```python
issuer = client.beta.organization.federation.issuers.create(
    name="github-actions",
    issuer_url="https://token.actions.githubusercontent.com",
    jwks={"type": "discovery"},
)
```

**3. Create the rule.** It names the issuer, the conditions to match, the target service account, the workspace, an OAuth scope and a token lifetime in seconds.

```python
client.beta.organization.federation.rules.create(
    name="gha-deploy",
    issuer_id=issuer.id,
    match={"audience": "https://api.anthropic.com",
           "claims": {"repository_id": "<repo-id>", "repository_owner_id": "<owner-id>",
                      "ref": "refs/heads/main", "event_name": "push"}},
    target={"type": "service_account", "service_account_id": sa.id},
    workspace_id="wrkspc_...",
    oauth_scope="workspace:developer",
    token_lifetime_seconds=600,
)
```

Fill in the two IDs from `gh api repos/OWNER/REPO --jq '.id, .owner.id'`, and keep them in quotes because claim values are strings.

**4. Put the service account in the rule's workspace.** Token exchange depends on this membership.

```python
client.beta.organization.service_accounts.workspaces.add(
    sa.id, workspace_id="wrkspc_...", workspace_role="workspace_developer"
)
```

Leave out step 4 when the rule uses the Default Workspace, where the service account is already present.